`agent_state.json` is a state file on the EFS volume of Anthropic's archived riv2025-long-horizon-coding-agent-demo, and a stale copy of it survived `make reset`. A fix that deletes state files before the subprocess starts was applied to `bedrock_entrypoint.py`. LEARNINGS.md further suggests letting `make reset` optionally delete the EFS `generated-app/` directory for a truly clean slate, sketched as follows:

```makefile
reset-efs:
    # Run inside a container that mounts the EFS volume
    aws ecs run-task ... --command "rm -rf /app/workspace/agent-runtime/generated-app"
```

The alternative it offers is documenting that `make reset` alone does not produce a fully clean EFS state.